**Sketching the switch statement for a Claude Managed Agents stream handler in TypeScript. Which cases should be on my checklist?**

A typical handler for `client.beta.sessions.events.stream(session.id)` covers six values of `event.type`:

- `agent.message`: go through `event.content` and print `block.text` for every block of type `text`.
- `agent.custom_tool_use`: a call to one of your custom tools, with `event.name` and `event.input`. Its `evaluated_permission` decides whether the tool gets run.
- `agent.tool_use` and `agent.mcp_tool_use`: when `evaluated_permission` is `"ask"`, the call is paused until you send a `user.tool_confirmation`.
- `session.status_idle`: stop, unless `stop_reason.type` is `requires_action`, which means the session is waiting on you.
- `session.status_terminated`: stop.